**The worker on Claude Models on Google Cloud (Anthropic managed)**

The worker for a Claude Managed Agents (beta) self-hosted environment on Claude Models on Google Cloud (Anthropic managed) is your own code rather than a prebuilt program. It talks directly to the Environments Work endpoints, authenticating with Google Cloud credentials. Give its Google Cloud identity `roles/claude.user` on the project; every permission a worker requires is part of that role. Store the worker's credentials where the agent's tool calls cannot reach them.